**Logs show four refusals for a single thing my user typed. How's that possible, and how should I count retries on the Claude API?**

One user turn can fan out into many Claude API requests. If an agent hands work to subagents, the agent and each subagent make their own calls, and several of them can come back with `stop_reason: "refusal"`. Four refusals from one message fits that pattern.

Set the retry budget for each request rather than for each user turn. With a shared per-turn allowance, the first refused request could spend it and leave none for the others. Keep in mind that every refused request counts against rate limits, and an unchanged retry to the same model is usually refused again.